For a local meetup, the developer of a climbing-gym booking app is preparing a talk on how Claude reads wall schedules from a server that stays inside the gym's network. One slide summarizes the feature's data handling, and two cells are still empty.

The feature is MCP tunnels on Claude Platform, which connect a workspace to private Model Context Protocol (MCP) servers. Both cells get the same entry:

| Program | Status |
| --- | --- |
| Zero data retention (ZDR) | Not eligible |
| HIPAA | Not eligible |

The slide should name `/v1/tunnels` as the endpoint these two statuses apply to. It should also say that MCP tunnels are a research preview on the Claude API, provided "as-is" with no uptime, support or continuity commitment, and that Anthropic may modify or discontinue them at any time.